`pack.mjs` is the packer of the html-plan plugin, found in the GitHub repository anthropics/claude-plugins-community. It runs under `node`, takes the plan page as its argument, inlines the runtime and local images, and writes `plan.packed.html`. The optional arguments are `--root`, which may be repeated, `-o`, `--lint-only`, `--artifact` and `--quiet`.

```
node runtime/pack.mjs plan.html [--root <repo>]… [-o out.html] [--lint-only] [--artifact] [--quiet]
```